**Data files in Claude Code prompts**

Claude Code works with a data file that you drag into the prompt or @-mention, meaning you type `@` to reference it. One example analyzes signups:

```text
read @reports/q1-signups.csv, summarize the key patterns, and write the results to an HTML page with charts, then open it in my browser
```

Another generates new copy from performance data:

```text
read @ads-performance.csv, find the underperforming headlines, and generate 20 new variations that stay under 90 characters
```

Replace each path with an @-mention of your own file, or drag the file in.